The `middleware` argument of `Anthropic()` in the Python SDK takes a list of middleware, such as the logging function shown here. The function receives an `APIRequest` and a `CallNext` and returns an `APIResponse[Any]`. It prints `request.method` and `request.url`, forwards the request, prints `response.status_code`, and returns the response. The output appears once per attempt, automatic retries included.

```python
from typing import Any

from anthropic import Anthropic, APIRequest, APIResponse, CallNext


def logging_middleware(request: APIRequest, call_next: CallNext) -> APIResponse[Any]:
    print(f"-> {request.method} {request.url}")
    response = call_next(request)
    print(f"<- {response.status_code}")
    return response


client = Anthropic(middleware=[logging_middleware])
```